`inferenceStreamIdleTimeoutSec`, the Gateway-only stream idle timeout key in Claude Desktop on 3P, works differently depending on whether keep-alive pings arrive. A ping is either an SSE (server-sent events) `ping` event or a `:` comment line. While pings keep coming, a session waits at least about five minutes and then waits the configured number of seconds on top of that. When no pings come, each attempt fails a minute or so after the configured number of silent seconds. An attempt that never receives response headers fails after 15 minutes at most.